"Link your Claude organization" is the label on the button that a developer places in a product to start Linked billing, the Claude Platform beta for customer-paid Claude usage. After clicking it, someone from the customer approves the developer's app on Claude's approval page. Approval requires the Admin or Billing role in the customer's Claude organization. The connection that results belongs to the organization, not to the individual who approved, and it remains in place if that individual leaves.